**How to retrieve a Cowork session transcript with the Compliance API**

These steps apply to Claude Enterprise organizations and to Cowork sessions started on claude.ai web or mobile. Anthropic announced the capability in beta on August 3, 2026.

**Step 1: Check the key and its scope.** The credential for these requests is the Compliance Access Key. According to Anthropic, the key that an organization already has works for Cowork transcripts, with this scope:

```
read:compliance_user_data
```

**Step 2: List the sessions.** Call the listing endpoint, which lists the Cowork sessions that began on web or mobile:

```
GET /v1/compliance/apps/sessions/remote
```

**Step 3: Fetch one transcript.** Put the identifier of the chosen session in place of `{session_id}` and call the messages endpoint:

```
GET /v1/compliance/apps/sessions/remote/{session_id}/messages
```

This request returns one transcript, for the session named in the path. An organization that wants the transcripts of several sessions makes the request once for each session, changing the `{session_id}` value each time.

The two endpoints divide the work between them. The shorter path, which ends in `remote`, lists sessions. The longer path, which ends in `messages`, returns the transcript of a single session. Both are used with the existing Compliance Access Key and the `read:compliance_user_data` scope, and both belong to a beta release for Enterprise accounts.